**My Zoom Video SDK app on Windows calls joinSession, it looks fine, and then nothing happens. None of my callbacks run. What am I missing?**

Most likely a Windows message pump, the loop that fetches and dispatches Windows messages. The `video-sdk/windows` skill in the partner-built Zoom plugin (Anthropic's knowledge-work-plugins repository) marks it as critical, explaining that the SDK delivers callbacks such as `onSessionJoin()` and `onError()` through Windows messages. Its quick start uses this loop:

```cpp
bool running = true;
while (running) {
    MSG msg;
    while (PeekMessage(&msg, NULL, 0, 0, PM_REMOVE)) {
        TranslateMessage(&msg);
        DispatchMessage(&msg);
    }

    // Your application logic here
    Sleep(10);
}
```

The inner loop calls `PeekMessage` with `PM_REMOVE`, then translates and dispatches each message. After it finishes, your own logic runs, followed by `Sleep(10)`.